An operations lead at a furniture retailer has noticed that colleagues comment on a report without realizing software wrote it, and without any way to change how it was made. He wants simple rules for his team.

Anthropic's September 29, 2026 article on Asana's human-agent teams recommends three practices for keeping agent work visible:

1. Bring agents in where the team reviews work. The request, the agent's steps and the results are then in one place, and reviewers can change the instructions or the output.
2. Make agent work visibly agent work, so people know an AI agent rather than a human colleague is doing it.
3. Enable reviewers to coach the agent's work. Asana's agents post their plan and steps in the shared task, which lets other reviewers add instructions or feedback.